**Q: I remember that Chat in Claude Desktop on third-party (3P) only used memory inside projects. Still true?**

A: Only for versions before Claude Desktop 20.3155.0 and for Claude for Government, where memory isn't used for conversations outside a project.

Inside a project, Claude can read, add to, and update that project's memory, the notes that the project's chats and tasks share. In Claude Desktop 20.3155.0 or later, a Chat conversation outside a project gets memory as well: Claude can read, add to, and update the user's memory, and tasks outside a project share those same notes. In either case, memory isn't used while it is paused, though a conversation that is already open doesn't always stop at once.